**WebSocket MCP servers in Claude Code plugins**

Among the Model Context Protocol (MCP) server types that a Claude Code plugin can use, WebSocket provides real-time communication in both directions. The plugin-dev toolkit's server types reference (anthropics/claude-plugins-official) calls it best for streaming and low-latency applications. It lists five use cases: real-time data streaming, live updates and notifications, collaborative editing, low-latency tool calls, and push notifications from the server.

An entry sets `"type": "ws"` and gives a `wss://` address. Credentials go in `headers`. The URL below is an example:

```json
{
  "realtime": {
    "type": "ws",
    "url": "wss://mcp.example.com/ws",
    "headers": {
      "Authorization": "Bearer ${TOKEN}",
      "X-Client-ID": "${CLIENT_ID}"
    }
  }
}
```

A connection goes through five stages. It opens with a handshake, which is a WebSocket upgrade request. That establishes a persistent bidirectional channel, over which JSON-RPC messages travel. Heartbeat messages keep the connection alive, and if it is lost, reconnection happens automatically.

The reference pairs this lifecycle with five best practices. Use WSS, meaning secure WebSocket, and never plain WS. Implement heartbeat/ping-pong. Handle reconnection logic. Buffer messages while the connection is down. Set connection timeouts. Note the two uses of similar letters: the `type` value is `"ws"`, while the URL scheme is the secure `wss://`.